A solo in-house lawyer spends weeks at a time buried in negotiations and fears that a filing date will pass while nobody is checking. The `ip-legal` plugin in Anthropic's claude-for-legal repository distinguishes two kinds of help. Commands run when the user invokes them, for working a matter. Agents run on a schedule, for things that move while the user is not looking.

The lawyer's worry belongs to the second kind. The plugin's scheduled agent, ip-renewal-watcher, runs weekly by default. It watches the portfolio register, computes the renewals, affidavits and maintenance due in the next 90 days, and posts a ranked deadline report. Its definition sits in the plugin at `agents/ip-renewal-watcher.md`. When the lawyer wants to look on demand instead, the command `/ip-legal:portfolio` shows deadlines for the same 90-day span.